A ski resort runs a lift-status bot on Claude Haiku 4.5 and a lesson-booking assistant on Claude Sonnet 4.5. One contractor must bring both to Claude Sonnet 5.6 and would like a single shared to-do list.

One list nearly covers both, because the Messages API migration steps for these two starting models differ in a single item. Only the Claude Haiku 4.5 path includes replacing any advisor that Claude Sonnet 5.6 rejects and expecting the advice to be encrypted. The contractor marks that line "lift bot only."

Everything else is common. Both apps replace assistant prefills, meaning text that the code supplies as the start of Claude's reply, and both replace the `output_format` parameter. The step that limits batch requests to 128,000 output tokens appears for neither Claude Haiku 4.5 nor Claude Sonnet 4.5, so it stays off the shared list.